**UpHome Control: a read-only plugin for building managers**

UpHome Control is a plugin listed in the Claude plugin marketplace, at claude.com/marketplace/plugins/uphome-control. Its purpose, as the listing states it, is to let people ask Claude about the buildings, apartments and controllers that they manage in UpHome Admin. Two conditions are attached. The plugin is read-only, so it serves for looking information up and does not change anything in UpHome Admin. It is also intended for a defined audience: UpHome customers in the European Union.

A plugin bundles several parts into one package, and UpHome Control has three. The first is a connector, a link between Claude and an outside service. It is listed under the name Uphome Control, spelled with a lowercase "h", and it connects to ai.up.homes. The second is a skill, a set of instructions for Claude on handling a kind of task, named "control". The third is a command, invoked by a name that begins with a slash, called /project-health.

Of these three, the connector is the part that reaches outside Claude, and ai.up.homes is the address it reaches. A property manager in the European Union who wants to ask about the apartments in one of their buildings adds the plugin through the listing's "Add to Claude" button.